**Porting our scheduled agents to Claude Platform on AWS. Anything extra needed on the agent itself?**

Yes, one field. On Claude Platform on AWS, every run of a Managed Agents scheduled deployment (beta) creates its session as an IAM role in your AWS account, so the agent has to name that role. Set `execution_identity` when you create the agent, replacing the sample ARN with your role's:

```json
{"type": "aws_role", "role_arn": "arn:aws:iam::123456789012:role/example-role"}
```

Three limits apply. Agent creation is the only time the role can be set. The Claude Console can't set it. The role must also be in the same AWS account.